A buyer in Infor M3 may want a morning view or an analysis of the impact of a delayed purchase order (PO). A production planner may need the manufacturing orders that are at risk, along with fixes, while a customer service rep deals with rush orders. All three sets of tasks fall within one Claude marketplace plugin, Infor Industry AI for Claude.